**Loopback, IPv6 and inbound traffic on Claude Code runners**

Loopback traffic may stay open on a self-hosted Claude Code runner that uses the Agent Proxy, which is in public beta, but a local DNS resolver may not be reachable, and neither may any other local service that forwards traffic. Outbound limits have to apply to both IPv4 and IPv6, and to the runner itself. Restrict inbound connections to the runner too. The outbound side of these requirements belongs to the runner egress rule.